A project created from the headcount folder in Claude Cowork keeps two pieces of reference material attached from month to month: the cost-center map and the FTE-vs-contractor rules, where FTE means full-time equivalent. The headcount folder is the one holding the Workday export, the headcount plan, and the payroll register used to reconcile headcount.